Before her strategy team adopts any research tool, an analyst named Hana fills in a short comparison sheet. One column asks whether the tool is proprietary or openly released. She has reached the row for a Claude plugin that her colleagues want for studying companies and markets.

The plugin is LMTY Skills, and it is open source. Its listing in the Claude marketplace, under the name `competitive-skills-by-lmty`, says so in a two-word sentence: "Open source." That statement follows the listing's description of the plugin as AI skills for company and market research, including researching any company and tracking how a market and its competitors are moving. Hana enters "open source" in the column for LMTY Skills and cites the marketplace listing beside it.